`managed-agents-2026-04-01` belongs to a class of Claude Platform values called beta headers. Their role is early access: with one, a developer can use experimental features and new model capabilities that have not yet become part of the standard API. This particular header is the one required for the agent toolset of Claude Managed Agents, the built-in tools such as `bash` and `grep` that are in beta on every model.